**Q: Pasted a Slack thread link. Claude says it can't read it. Why?**

Claude Tag's access to a linked Slack thread depends on the channel that thread is in. For a public channel, Claude must be a member of that channel. For a private channel, Claude can read the threads only from inside that channel, so a link pasted somewhere else won't work.

There are two fixes. If the linked channel is public, go to that channel and add Claude:

```text
/invite @Claude
```

Otherwise, forward the messages to a channel Claude is in instead of linking them. Claude reads forwarded messages, so you don't need to retype what they say.